The ap-processor skill in Anthropic's Small Business plugin sets an order of steps for vendor names. Claude is to fuzzy-match a name against existing vendors first, propose the match, and create a record only when the owner confirms the vendor is genuinely new. The skill warns that making a new vendor for every branch number or formatting variant splits the history that makes future coding automatic and makes the accounts-payable (AP) aging report wrong.